**Which words set off the Bio-Research plugin's scvi-tools skill? Do I have to name a specific model?**

A model name is one kind of trigger, but not the only one. The description at the top of the skill's `SKILL.md`, in Anthropic's knowledge-work-plugins repository, says triggers include mentions of nine model or method names: scVI, scANVI, totalVI, PeakVI, MultiVI, DestVI, veloVI, sysVI and scArches. The same list contains general terms that name no model at all: variational autoencoder, VAE, batch correction, data integration, multi-modal, CITE-seq, multiome, reference mapping and latent space. A request that mentions batch correction or a CITE-seq dataset therefore uses a listed trigger term even if the person has never heard of scVI or totalVI.